**Q: When mixing embedding search with keyword search, I figured a 50/50 split is the standard. What does Anthropic's example use, and can I change it?**

The default is 80/20 in favor of semantic search, and you can adjust it. The hybrid search function `retrieve_advanced` in the Claude Cookbook guide "Enhancing RAG with contextual retrieval" (September 13, 2024) merges semantic results from `ContextualVectorDB` (the embedding store) with BM25 keyword results from Elasticsearch. Its Python signature carries the weights:

```python
def retrieve_advanced(
    query: str,
    db: ContextualVectorDB,
    es_bm25: ElasticsearchBM25,
    k: int,
    semantic_weight: float = 0.8,
    bm25_weight: float = 0.2,
):
```

Pass different values for `semantic_weight` and `bm25_weight` to shift the balance between semantic understanding and keyword precision. Semantic search captures paraphrases and conceptual similarity, while BM25 catches exact terminology and function names, so experiment to find what suits your data.